A parent organization admin at a bus-and-rail operator receives three requests from the internal tools team in one afternoon. The operator is enrolled in Centralized Management, includes a Claude Enterprise organization, and wants keys that work across all organizations under the parent: one to read groups, one to chart spending, and one to gather activity records.

On the API keys page of admin.claude.com, under **Identity and access**, her role covers two of the three. A key with group scopes only can be created and deleted by a parent organization owner or admin, so she makes that one. The parent-level `read:analytics` key, which reports usage and cost across the parent organization, is also open to an owner or admin. The activity-records key needs Compliance API scopes, and those require the parent organization owner role, so she forwards the third request to the owner.